**Q: Cookbook tool eval report: which top-line numbers?**

Four of them. The Python "Tool evaluation" notebook in the Claude Cookbook (September 10, 2025) opens its report with accuracy, average task duration, average tool calls per task, and total tool calls. The header template is:

```python
REPORT_HEADER = """
# Evaluation Report

## Summary

- **Accuracy**: {correct}/{total} ({accuracy:.1f}%)
- **Average Task Duration**: {average_duration_s:.2f}s
- **Average Tool Calls per Task**: {average_tool_calls:.2f}
- **Total Tool Calls**: {total_tool_calls}

---
"""
```

Accuracy appears both as a correct/total fraction and as a percentage with one decimal place. Duration is in seconds with two decimals, and the average call count also gets two decimals. The notebook's sample run with a calculator tool reported 7/8 (87.5%), 22.73s, 7.75 calls per task and 62 calls in total.